Kwame maintains a small command-line tool for his research lab. A colleague asks him to add two commands: one that shows the details of one specific deployment, and one that changes it. Out of habit from other services, he starts writing the change command with a `PUT` request.

In the beta Deployments API of the Claude API, updates use `POST`. A single deployment is addressed by putting its ID, written `{deployment_id}`, into the path, and the same path serves both reading and updating:

```
GET  /v1/deployments/{deployment_id}    # Get Deployment
POST /v1/deployments/{deployment_id}    # Update Deployment
```

So Kwame's "show" command sends `GET /v1/deployments/{deployment_id}`, and his "change" command sends `POST /v1/deployments/{deployment_id}`, replacing the placeholder with the real ID in each case.